**Before I open a pull request I'd like Claude Code to check my branch for security holes. Is there a built-in for that, and does it scan the whole repo?**

The built-in command is `/security-review`, and it looks at your branch's changes, not the entire codebase. Claude Code takes the diff between your current branch and the default branch on `origin`, then analyzes it for vulnerabilities such as injection, auth issues, and data exposure.

Because the comparison is made against origin's default branch, the repository needs a remote named `origin`. If the review stops with an `ambiguous argument` error, Claude Code's error reference has an entry for it.